**Q: A teammate told me compaction is just another option on a normal `client.Messages.Create` call in the Claude C# SDK. Is that all it takes?**

No. Compaction is a beta feature, so the request goes through `client.Beta.Messages.Create` and uses the types in `Anthropic.Models.Beta.Messages`. Two properties enable it: `Betas` carries the flag `compact-2026-01-12`, and `ContextManagement` holds a `BetaContextManagementConfig` whose `Edits` list contains a `BetaCompact20260112Edit`. They sit next to the usual `Model`, `MaxTokens` and `Messages`. The params class is the beta namespace's `MessageCreateParams`, which has no `Beta` prefix, and the call returns a `BetaMessage`.

```csharp
using Anthropic.Models.Beta.Messages;

var betaParams = new MessageCreateParams
{
    Model = "claude-opus-5-6",
    MaxTokens = 16000,
    Betas = ["compact-2026-01-12"],
    ContextManagement = new BetaContextManagementConfig
    {
        Edits = [new BetaCompact20260112Edit()],
    },
    Messages = messages,   // your conversation history
};
BetaMessage resp = await client.Beta.Messages.Create(betaParams);
```